**When a JWT library refuses a valid Claude token**

A correctly configured authorization server for Claude Tag's federated agent access trusts `https://identity.anthropic.com/agents` as issuer, loads keys through its discovery document, and permits only ES256. Even with those settings right, the grant can fail because of the token's `typ` header. The server has to allow two values there, and certain libraries turn one of them away by default. Besides `JWT`, configure the library to accept `oauth-wag+jwt`.